**`data/` on Docker Compose, `mcp-tunnel` on Helm and Argo CD**

`data/` (Docker Compose) and the `mcp-tunnel` Secret (Helm and Argo CD) can contain a certificate authority (CA) that is already on a Claude Enterprise MCP tunnel. Setup keeps that CA when it runs again, so neither should be deleted before a rerun, with or without a new setup token. If your install has another name, read that name in place of `mcp-tunnel`. Research preview tunnels follow this only on release 3.0.0 or later.